The role-conditional work-product header is a rule in the cold-start-interview skill of Anthropic's ip-legal plugin (claude-for-legal repository). When Claude writes the `## Outputs` part of the practice profile, it is told to choose one header based on what `## Who's using this` says about the user. A lawyer gets the privileged/work-product header, and a non-lawyer gets the research-notes header. The skill tells Claude not to write both variants.